**An `errored` batch result caused by user-profile billing**

One cause of a single `errored` result with an `invalid_request_error` in a message batch, while the remaining requests proceed normally, is an attempt to charge a customer's user profile. Message Batches currently cannot bill that way, so the beta setting shown below fails for the request that carries it, at no charge to anyone. Fix it by removing `billing_policy` or switching `bill_to` to `"self"`.

```json
{"type": "billing_policy", "bill_to": "user_profile"}
```